How the renderer treats headings, tables, writing space and print-safety is something Claude is told to check before any Word document is rendered. At that point `differentiation.json`, the file passed to the render script, already exists, and Claude changes it if needed, while the subject file's document templates apply as written. The explanation sits in the "Word path only" part of `references/differentiation-json.md`, which belongs to the k12-lesson-differentiation skill in Anthropic's anthropics/k12-teacher-skills repository.